Monthly API credits on a Claude Team plan are set per seat: $20 for each Standard seat and $100 for each Premium seat. Discounted Team plans (Nonprofit, Scientists) get the same per-seat amounts in USD. The credits for all seats are pooled into one monthly balance for the Claude Platform, and that balance is capped at $500. The pool is calculated from the seats on the plan when the credits are granted.